**Timeline: the first Windows session after an srt release narrows the readable list**

Anthropic Sandbox Runtime (srt) on Windows (alpha) keeps a profile grant, an on-disk read permission on the user's tool directories. This sequence applies when that grant was made with an older list on the same profile and the new release narrows it, and also when a grant's own run was cut short.

1. **The refresh begins.** `initialize()` re-runs the grant before the session starts, as the user and without prompting. No other sandbox session or command may be running; if one is, it rejects with `profile_grant_blocked_by_session`.
2. **Entries come off.** Entries that left the list are removed, along with what they handed down to everything beneath them and any empty directories the grant created for them. A recorded object that no longer exists is dropped, and a moved one has its entry taken off at its new location.
3. **The user waits.** On a large profile this can take minutes, once. The `onWindowsProfileGrantProgress` option reports progress.
4. **The limit.** The run gets 30 minutes, the same as the install. Beyond that, `initialize()` rejects with `srt_win_timeout` and no session starts. The next start skips finished trees but walks a single tree again from its top.
5. **The run finishes with leftovers.** Entries that could not be removed (access denied, an unreachable volume) do not stop the session. `getWindowsProfileReadWarnings()` reports each path as `profile_stale_allow`, and such a path may stay readable to sandboxed commands until its entry is removed.
6. **Later starts.** `initialize()` retries those paths alone, at most every six hours, on local volumes only, stopping after about ten seconds. `srt-win profile retry-stale` tries them all at any time.